**Q: When I use Claude with Qlik, what does each side contribute, and what are the answers supposed to rest on?**

The Qlik listing in the Claude Marketplace addresses this in one sentence: "Qlik MCP combines Claude's reasoning with Qlik's analytics engine so decisions are grounded in your organization's approved data." Qlik MCP is the listing's name for the integration that connects Claude to a Qlik Cloud tenant. By that description, Claude supplies the reasoning and Qlik supplies the analytics engine. The grounding in an organization's approved data is the listing's own claim about what the combination achieves, and it matches the listing's stated aim of working with trusted, governed data and analytics.